**Q: Getting a 400 from the Claude API on the third request of a long server-tool turn. We only store the newest assistant response. Related?**

**A:** Very likely, if the earlier responses stopped with `pause_turn`, the stop reason returned when the server-side tool loop (code execution, web search and so on) hits its iteration limit. Paused responses depend on each other. A later one can open with the result of a tool call that was made in an earlier one. When your `messages` list no longer contains that call, the API returns a 400.

The fix is to keep every paused response. Append each one as a new assistant message, unchanged, instead of replacing or discarding the one before it, and send the whole history on each resume.